Workload Authorization Grant, or WAG, is an open standard built on OAuth. In Claude Tag, where Anthropic announced it as a public beta on December 8, 2026, WAG gives every agent its own short-lived credential for reaching an organization's systems. That individual credential takes the place of a shared API key, so agents no longer all authenticate with the same secret.